Surveyors at a mapping company upload drone photos, PDF plats and measurement spreadsheets to Claude projects. A developer building a gallery of those uploads filters on IDs that begin with `claude_file_` and notices that one field team's uploads never appear.

All of these uploads are `project_file` attachments in the Compliance API, but their IDs take two forms. Most start with `claude_file_`. In a project that belongs to the new projects experience, where Claude coordinates work in one ongoing conversation, they start with `claude_proj_file_`. The missing team uses that kind of project.

Filtering on the `type` field from List project attachments catches both: keep entries where `type` is `project_file`, then fetch each with Download file content. The other type, `project_doc`, holds plain-text documents. Access requires a Claude Enterprise organization and a Compliance Access Key with the `read:compliance_user_data` scope.